A finance director at a logistics firm notices that the company's AI bill no longer behaves like a bill for a chat tool, and she wonders whether Anthropic has acknowledged the change. It has. On July 2, 2026, Anthropic announced three additions for Claude Enterprise: richer admin analytics, model-level entitlements (admin control over which Claude models are available to whom), and spend alerts.

Anthropic's stated reason matches what she observed. As Claude takes on increasingly difficult and complex agentic work across an organization, usage and cost patterns look different from those of a standard chat tool. According to Anthropic, the controls give admins visibility into how Claude is being used and tools to manage what it costs. Her next step is to ask the company's Claude Enterprise admin to open the usage and cost breakdowns in the admin console.